**Resume agent** confirms the end of a pause on a flagged agent in Claude Managed Agents. From then on, new sessions are able to start again. A session that the pause stopped carries on at its next message, though the sandboxes that the pause ended don't come back. If automatic pause is turned on for risk detection, the next check can pause the agent once more.